A maker of warehouse robots writes its fleet controller in Rust and its reporting dashboard in Ruby. Both need to ask Claude for plain-language explanations of fault logs, and an engineer has begun hand-writing HTTP wrappers for each, assuming only Python is supported.

The wrappers are optional, since both languages have a client SDK for the Claude API. The full set covers eight languages: Python, TypeScript, C#, Go, Java, PHP, Ruby and Rust. One condition affects this team: the Rust SDK is in beta. None of the other seven carries that label.

The dashboard can adopt the Ruby SDK, and the controller team can decide whether a beta Rust SDK suits their release plans or whether to call the REST API at `https://api.anthropic.com` directly. The SDK overview is at https://platform.claude.com/docs/en/cli-sdks-libraries/overview.